**Q: Our team already uses Notion, Canva, Figma, and Stripe every day. What did Anthropic suggest doing with each of those once they're connected to Claude?**

Anthropic listed one possible use for each in its July 14, 2025 announcement of the Claude connectors directory, a catalog of tools that connect to Claude. For Notion, under the label "Ship faster," the suggestion was turning Claude discussions into organized Notion roadmaps. With Canva, labeled "Create designs," it was transforming creative briefs into social media posts. The Figma example, "Improved design to code," was turning Figma files into production-ready code. Stripe came under "Manage payments," where the use was accessing Stripe customer data and payment information. Anthropic presented these as some of the ways you could use Claude with connected tools.